**Leaving a QuickDesign CLI job for hours**

A user can walk away from a QuickDesign CLI job for hours and still pick it up, and according to the CLI's README the R2 result URLs for finished output do not expire. This is possible because the state of each job is recorded on the server side, in two tables named `ugc_video_jobs` and `image_generation_jobs`. Those tables belong to QuickDesign's backend service, known as the BFF.